**Q: New to this. What does it mean when `github_app_installation_linked` shows up in our Compliance API feed?**

A: It means an installation of the Claude GitHub App or the Claude Approvals GitHub App was linked to your organization. An installation here is a GitHub organization or a GitHub user account on which the App is installed. Once it is linked, your organization's Claude Code features can act on that GitHub account's repositories through it. The opposite event is `github_app_installation_unlinked`: the installation was unlinked, and Claude Code features can no longer act on those repositories through that installation. Both types cover either App, and you can request them from `GET /v1/compliance/activities` with the `activity_types[]` filter.